**Always allow for connectors on Enterprise custom roles**

**Always allow** is a choice on a connector's approval prompt in Claude, and it may be missing for someone who has a custom role on an Enterprise plan. An Owner is the person to ask in that case. The Owner sets that connector to **Always allow** for the role in **Organization settings > Roles**, at claude.ai/admin-settings/roles. This is one fix for frequent approval requests in Claude Science (beta).